**My MCP server generates skill content on the fly, so I can't publish fixed hashes. How do I expose a skill like that, and will hosts load it?**

The MCP Skills extension (`io.modelcontextprotocol/skills`) covers this case. For generated content without stable digests, the skill entry declares its resources as dynamic:

```json
"resources": "dynamic"
```

Loading isn't guaranteed, because hosts MAY decline dynamic skills. A host that accepts one has two obligations. It MUST still verify the frontmatter of `SKILL.md`, and it MUST NOT treat a persisted user approval as covering arbitrary future content. Plan for some hosts refusing the skill altogether, and don't count on an approval given once applying to whatever your server generates later.